Marta handles IT support for a research institute. A postdoc has filed a ticket saying that he wants to ask about his lab's records from inside Claude, and he asks whether anything has to be switched on first.

One thing does. The Benchling connector, which brings Benchling's scientific AI into Claude, has a prerequisite on the Benchling side. Its listing in the Claude marketplace says: "To use, AI Chat must be enabled in your Benchling account." Adding the connector to Claude is therefore not enough if AI Chat is off. Marta replies that the postdoc should confirm AI Chat is enabled in his Benchling account, and she points him to claude.com/marketplace/plugins/benchling, where the connector has an "Add to Claude" button.